**Q: To break a PDF into one file per page with pypdf, I think Anthropic's `pdf` skill makes a fresh writer for every page rather than reusing one. Have I got that right?**

Yes. In the `pdf` skill from the anthropics/skills repository, the split example loops with `enumerate(reader.pages)` and creates a new `PdfWriter()` inside the loop. Each writer receives just that one page through `add_page` and writes it to its own file. The file name is `f"page_{i+1}.pdf"`, so the outputs are `page_1.pdf`, `page_2.pdf` and so on.

```python
from pypdf import PdfReader, PdfWriter

reader = PdfReader("input.pdf")
for i, page in enumerate(reader.pages):
    writer = PdfWriter()
    writer.add_page(page)
    with open(f"page_{i+1}.pdf", "wb") as output:
        writer.write(output)
```